**Runbook: high-impact changes to an EFS workspace**

On-call staff should read the matching entry before altering keys or storage for a Claude Platform workspace that uses Enterprise Frontier Safeguards (EFS). EFS is in beta and writes Sealed Safety Data, an encrypted form of prompts, responses and model reasoning, to a bucket in your own cloud account.

**Attaching a customer-managed key**
- Reversible: no. The attachment is permanent.
- Side effect: some features are turned off.
- Before acting: find out which features are affected and confirm that the workspace can do without them.

**Disabling or revoking a key that has already taken effect**
- Effect: requests to the workspace may go on succeeding for as long as an hour, and then they fail.
- Caution: successful responses shortly after the change don't show that the workspace is unaffected. Treat a disabled key as an approaching outage.

**Taking the workspace off customer-owned storage**
- Effect: the workspace exits EFS, because customer-owned storage is a requirement of EFS.
- Before acting: confirm that the workspace's owners intend to leave EFS and aren't expecting only a storage change.

**Retiring the old bucket**
- First choice: once the bucket is no longer in use, delete its storage destination.
- If deletion isn't possible: contact your Anthropic account team, and keep Anthropic's access to the bucket in place until you have talked with them.
- No exception for old data: the same rule holds when all of the bucket's contents have passed the retention period.